**Worked example: getting ready for a major call with Claude Cowork**

Dana, an account manager, has an important call coming up. What she needs to know is scattered across her calendar, Slack, her email and notes from earlier meetings. Collecting it herself would mean going through four places one after another.

*Choosing the product.* Call preparation of this kind is a job with several steps, so it suits Claude Cowork, where a user can delegate complete, multi-step work to Claude. Claude Cowork can help prepare for a major call by pulling context from exactly these four places: the calendar, Slack, email and past meeting notes.

*Stating the job.* Dana describes the whole outcome in one request: "Help me prepare for my call with this client. Pull context from my calendar, Slack, email and past meeting notes."

*Choosing how to take part.* Dana has opinions about which topics matter most for this call, and she wants to share them. That makes working alongside Claude the right option for her, since it is the way of working in Claude Cowork meant for times when the user wants to provide input. Letting a task run on a schedule is the alternative, and it fits times when the user would rather focus on other priorities.

*Seeing it demonstrated.* Claude Academy has a 4-minute video tutorial, "Delegating and scheduling tasks in Claude Cowork," that shows preparation for a major call. The same video demonstrates how to set up recurring tasks that run automatically on a schedule.